**Record which organization created each conversation**

An application that spreads Claude API traffic over several organizations has to replay every saved Claude Opus 5.6 conversation through the organization where it began. Sent through an unrelated one, the conversation loses its thinking blocks, because the API drops them. When conversations really must move between organizations you own, your account team is the one to ask about linking. The underlying rule is that Claude Opus 5.6 thinking blocks function only in the producing account or a linked account.